**Q: What's `adspirer-analytics-agent` for?**

It is the agent included in the Adspirer Marketing Analytics plugin for Claude, and it is meant for multi-step read-only analysis. The agent coordinates marketing-analytics reporting, attribution and funnel diagnosis across ad platforms and web analytics. To do so it uses the plugin's Analytics skills, whose names begin with `adspirer-analytics-`, for example `adspirer-analytics-cross-channel` and `adspirer-analytics-attribution`. Each skill covers its own area, and the agent's role is to coordinate them when an analysis takes several steps. Its work stays read-only, like the rest of the plugin.